Two teams at a manufacturing company automate their Claude Enterprise add-ons. One plans to clear 200 team-level install rules on Monday morning, while the other runs a job at that hour that edits the same catalog. Each has budgeted as if it were the only one sending requests.

They share one allowance. The Remove Plugin Installation Setting endpoint of the Claude Plugins API (`DELETE /v1/organizations/plugins/{plugin_id}/installation_settings/{target}`) has a rate limit of 60 requests per minute per organization. That limit is shared by all Plugins API requests that create, change, or delete something, so the other team's edits count against the same 60. The 200 removals alone need more than three minutes.

The teams should pace their combined writes under 60 per minute or stagger the jobs. Installation-setting writes for any single Plugin should also be sent one at a time.